A Java tool that exports book-club chat transcripts to HTML walks through each message's content, asking whether it is a list of blocks and visiting it if so. With v3 of the Claude API's Java SDK, the nested content class and its accessor methods no longer have the names the exporter uses.

The nested `MessageParam.Content` class has become a top-level class called `MessageContentParam`. In its method names, the part `BlockParams` is replaced by `ContentBlockParams`:

| v2 | v3 |
| --- | --- |
| `ofBlockParams` | `ofContentBlockParams` |
| `blockParams()` | `contentBlockParams()` |
| `isBlockParams()` | `isContentBlockParams()` |
| `asBlockParams()` | `asContentBlockParams()` |
| `visitBlockParams` (visitor) | `visitContentBlockParams` |

Beta code gets a matching rename. There the v2 names contained `BetaContentBlockParams`, which also turns into `ContentBlockParams`, and the content class is `BetaMessageContentParam`. The exporter needs a new import, updated calls and a renamed visitor method.